An "esptool not found" error on Windows can be avoided without touching PATH by running the tool as a Python module:

```
python -m esptool ...
```

Fixing PATH is the other approach, either by adding `%APPDATA%\Python\Python3XX\Scripts` under System Properties → Environment Variables or by running the Python installer again with "Add Python to PATH" ticked. These three options apply when esptool is called from other tools or by hand, outside m5-onboard, the M5Stack provisioning skill in the cwc-makers plugin that recommends them.